**Comparing prompt versions for a legal-clause classifier**

Six versions of a contract-clause classifier built on the Claude API sit in six folders, and the developer keeps a spreadsheet by hand to remember which did best. In an eval hillclimb (trying changes round by round and scoring each version, called a variant, on an eval set), this job belongs to a custom results page, an HTML file built in addition to `report.html`. That page opens with the variants, one row each. A row carries a one-line description of the change, the held-out score with its interval, the train score, and the guardrail and cost columns of the hillclimb status table. The best variant is marked. The numbers are computed from the run files, such as `results.jsonl` and `_state.json`, and never typed in. The per-case table comes after this one.